A port published on loopback can still be reached by machines on the host's local network under some Docker Engine releases before 28.3.3. That matters for the self-hosted Claude Managed Agents Docker Compose stack, which puts port 8400 on `127.0.0.1` of the Docker host, so use version 28.3.3 or newer. When you deliberately want the port on a different address, the variable to set in the `.env` file is `CMA_PUBLISH_ADDRESS`.